The cold-start-interview skill in Anthropic's employment-legal plugin (claude-for-legal repository) uses Box as its example of telling a user how to connect a missing integration. In Claude Cowork, the path it gives is Settings → Connectors → Add → Box → sign in. In Claude Code, the user adds the Box MCP to their config or does so via `/mcp`. The example also makes clear that Box is optional: the plugin works without it, but the user pastes documents in, whereas connecting Box makes document pulls automatic.